`/oauth2/v1/token` is the token endpoint of the Okta org authorization server, recognizable because its path contains no authorization server ID. Tokens from it fail the needs of Claude API Workload Identity Federation: Okta does not publish signing keys for them, so an outside party has no way to validate them. The workload has to get its token from an Okta custom authorization server. The built-in `default` server counts as one.